# GitLab on the Claude Marketplace

GitLab is one of the products on the Claude Marketplace that carry the label "Powered by Claude". Its listing presents it as a unified DevSecOps platform, a term for combining development, security and operations work. The listing names three groups of users: developers, security teams and platform teams. It also names four activities that these groups carry out on the platform: planning, building, securing and shipping software.

Two named components make up the agent side of the product as GitLab's listing describes it.

The first is GitLab Duo Agent Platform. According to the listing, it lets teams orchestrate Claude-powered AI agents, meaning that teams direct and coordinate them, and it does so across the full software lifecycle.

The second is GitLab Orbit, whose job is grounding, or tying what an agent does to information about the real project. The listing says that Orbit keeps the agents of Duo Agent Platform grounded in three things: the team's repo data, its dependencies and the current project context. The stated purpose is that the agents' actions stay accurate.

Where this work happens is also part of the description. The listing puts it in one sentence: "Everything runs inside your GitLab environment, against your code and your controls." Read together, the claims are that Duo Agent Platform coordinates the Claude-powered agents, that Orbit supplies them with project context, and that both operate within the customer's own GitLab environment, on the customer's code and under the customer's controls.